**Q: Am I right that the customer-escalation skill in Anthropic's customer-support plugin checks whether a ticket deserves escalating before it drafts anything?**

Yes, that check is part of its first step, "Understand the Issue." The skill tells Claude to parse the input and determine five things: what's broken or needed, who's affected (specific customers, a segment, or all users), how long the issue has lasted, what's been tried, and why it should be escalated now. The duration question covers both when the problem started and how long the customer has been waiting. Claude is then directed to the skill's "When to Escalate vs. Handle in Support" criteria to confirm that escalation is warranted. Writing the escalation brief comes later, at step six.